**Q: Can I sort my Claude Code sessions in VS Code into something like folders? And if I delete one of those, do I lose the chats inside?**

The Claude Code VS Code extension calls these groups. In the sessions list, right-click a session and use the menu to add it to a new or existing group, or to take it out of one. The menu's labels vary with the **New Look** setting. To move several at once, `Cmd`-click (Mac) or `Ctrl`-click (Windows/Linux) each session, then right-click the selection.

Right-click a group's header to rename or delete the group. Your chats survive that deletion: the group's sessions go back to the ungrouped list.